Tomás maintains a connector that gives Claude access to his company's tools, yet his users keep typing out the same background and the same order of calls. Access alone hasn't told Claude how the work should go. Anthropic's skills guide describes a category for this, MCP enhancement: a skill that adds workflow guidance to the tool access an MCP server provides.

According to the guide, such skills coordinate multiple MCP calls in sequence, embed domain expertise, provide context users would otherwise need to specify, and include error handling for common MCP issues. Its real example comes from Sentry. The sentry-code-review skill is described this way: "Automatically analyzes and fixes detected bugs in GitHub Pull Requests using Sentry's error monitoring data via their MCP server."